Mei is building a remote piano-lesson site. Her code turns the camera on, and now she needs the teacher's own picture drawn in a chosen spot on the page at a chosen size.

In the Custom Video guide of the partner-built Zoom plugin, found in Anthropic's knowledge-work-plugins GitHub repository, Zoom Video SDK video is drawn by a call of its own, `stream.renderVideo`. Its arguments are the target element, a user ID, width, height, x offset, y offset and a quality level from 1 to 4. The local video is rendered after `startVideo()`:

```javascript
const stream = client.getMediaStream();
await stream.startVideo();
await stream.renderVideo(
  document.querySelector('#my-video'),
  client.getSessionInfo().userId,
  1280, 720,  // width, height
  0, 0,       // x, y offset
  3           // quality (1-4)
);
```

Here `client` is the joined Video SDK client. The local user's ID comes from `client.getSessionInfo().userId`, and the example draws at 1280x720, offset 0,0 and quality 3.